Sessions that developers start on Lucía's infrastructure work fine, but every session launched by the organization's bot exits right away with "no human creator".

The cause is a filter in her wrapper script, the executable the runner starts in place of the Claude Code binary in a self-hosted environment (public beta on Team and Enterprise plans):

```bash
"$CLAUDE_RUNNER_CLAUDE_BIN" self-hosted-runner decode-token \
 | jq -re '.act.sub // "" | select(startswith("user:"))'
```

In the session JWT, `act.sub` begins with `user:` when a human created the session. Sessions created by an organization service identity, such as bot and agent sessions, carry an `agent:` subject instead, so a wrapper that requires `user:` refuses them. Because her environment serves those sessions, Lucía has to decide explicitly whether the wrapper falls back to a default credential for `agent:` subjects instead of exiting.